**Details** is the Claude Science option that shows how a result was made. Open a figure, table or other scientific result and select it to see the version, when the result was made, the code behind it and the packages that code used. Figures, tables and protein structures made in the cloud also list the data files behind them. Figures and tables made on your own computer or server list the files that their code names.